**Replies to Claude Tag's cross-channel posts**

When Claude Tag is asked from a Slack channel to post in another channel, it follows the thread it posted into. Replies there reach the session you asked in, and Claude responds in your conversation, not in the other thread. Those replies do not reach it while the conversation where you asked includes guests or is shared with another organization. A request from a one-to-one DM works differently: replies under the post do not reach the DM, so follow up by replying in the DM.